# Case study: Booz Allen's review with Claude Mythos Preview

Booz Allen was one of the organizations in Anthropic's earlier limited-access program for Claude Mythos models. Anthropic described its results on November 30, 2026, when announcing Claude Mythos 5.2 in AWS GovCloud (US).

**The work**

- Model: Claude Mythos Preview
- Staff: one analyst
- Scope: eight production systems across 138 repositories
- Time: twelve days

**The baseline.** Booz Allen says that a review at that scale would otherwise have taken several months with a larger team.

**The company's view.** Brad Medairy, president of national cybersecurity at Booz Allen, said: "To ensure U.S. advantage against adversaries, it's critical that the government can use cyber models to proactively harden against rapidly evolving threats." He added: "Our research shows that vulnerability discovery remains a clear U.S. advantage over other global models — an important differentiator to maintain."

**What follows discovery.** Finding a vulnerability is only part of the job. According to Anthropic, Mythos can find vulnerabilities and draft fixes, yet people who know their systems are needed to verify what was found, to decide what matters most and to approve each fix.

That human work increases as findings multiply, which is why Anthropic states that "Validation is the new bottleneck." Its advice to IT leaders who are speeding up discovery is to plan for more capacity in validation (verifying findings) and remediation (fixing them).